**AgentbaseAI Inc. copyright in anthropics/claude-quickstarts**

"Copyright (c) 2025 AgentbaseAI Inc." is the line that heads an MIT license text inside the anthropics/claude-quickstarts repository, in `managed-agents/assistant-ui/components/NOTICE.md`. That 2025 copyright and the MIT terms cover code that the quickstart copied in from assistant-ui, the library that supplies the whole frontend of its chat app. The files in question are the assistant-ui copy-in components shipped with the assistant-ui × Claude Managed Agents quickstart, including `components/assistant-ui/` and `lib/utils.ts`.